**Setting up a generic HTTP connector in our BI tool**

*I'm an analyst, not much of a coder. Our BI tool's REST connector has a box for custom headers. Beyond my Analytics API key, does the Claude Enterprise Analytics API expect anything there?*

Yes, add the `anthropic-version` header. It is how this API handles versioning, and it should be sent on every request. Put it in the connector's shared or default header settings so that it accompanies each call the tool makes, including follow-up calls for later pages of a report and scheduled refreshes. If you create separate connections for engagement data and for cost data, set the header in each one. Anthropic's API versions page lists the versions available to use as the value.